Viktor's job tracker sweeps finished agent turns and marks them done. One turn had postponed a tool call, and when it resumed the tool no longer existed. The result was an error with no stated reason, and the sweep recorded a clean finish.

Version 0.3.204 of the Claude Agent SDK for TypeScript gave such endings their own `terminal_reason`, the value that says why a turn ended. It added `tool_deferred_unavailable`, for a deferred tool resume that found the tool gone (previously an `is_error` result with no reason), and `turn_setup_failed`, for when the turn-input builder threw before the turn started. Both classify as dead turns, so commands consumed by them report the `command_lifecycle` state `cancelled`. Viktor's sweep should treat these two reasons as failures instead of completions.